A freelance medical translator plans to mask the patient's details in a discharge summary before working on it with an AI. His worry concerns the end of the job: the finished document has to carry the real name, date of birth and record number again, and he does not want to retype them from the original.

The Redacta plugin, listed on the Claude marketplace, does not make a one-way change. It replaces patient identifiers and personal data with labelled tokens, and its listing says the process "is fully reversible via a token map." That map is what lets the original identifiers be restored in place of the tokens. For the translator, this means the masked text can be used during the work and the real details brought back afterwards through Redacta.